**Is adding `api.anthropic.com` to the host list all it takes?**

*I want code in a `limited` Claude Managed Agents sandbox to call Claude, with a key stored in a vault.*

Adding the host is necessary but not sufficient. In Managed Agents (beta), code in a sandbox with `limited` networking can call the Claude API if `allowed_hosts` lets it reach `api.anthropic.com`. The API still rejects some of those calls, depending on what the call does and which organization owns its key. Before December 14, 2026, it rejects fewer of them.

The vault part of your plan should be dropped. Do not give the agent an API key or access token for the Claude API in any environment, and storing it in a vault is no exception.